**Which message should come last when you restart after bad output?**

Your own most recent message should. When a response on a Claude API message thread (beta) fails to match its schema, the restart sends the conversation without that response, so it ends where you last spoke. Watch for one trap: if you use the SDK thread helper, the mismatched reply may still be in its params as the closing `assistant` message, and it has to be taken out of `messages` beforehand. The request that performs the restart is a new create request:

```json
"thread": {"type": "create"}
```